**Preserved thinking on Amazon Bedrock: same model list as the Claude API?**

It depends on which Bedrock offering you mean. On Amazon Bedrock, as opposed to Amazon Bedrock (bedrock-runtime), preserved thinking is available through the Messages API for just four models: Claude Fable 5.1, Claude Opus 5.5, Claude Sonnet 5.5, and Claude Haiku 5.5.

That leaves out five models that the Claude API covers: Claude Fable 5.2, Claude Mythos 5.2, Claude Mythos 5.1, Claude Opus 5.6, and Claude Sonnet 5.6. Amazon Bedrock (bedrock-runtime) lists all nine through the Messages API. Preserved thinking is the feature that determines whether the model can use a thinking block you send back from an earlier turn.